Predicting what a refused Claude API request turns into on the server side means reasoning one attempt at a time, since settings are resolved for each attempt. A developer reviewing such a request also has to check how it combines with whichever other features are in use. Both matters, per-attempt settings and interaction with other features, fall under the rules that Anthropic documents for `fallbacks`, the request field behind server-side fallback.